Giving a Zoom Rooms location a different parent location has its own endpoint in the Zoom Rooms API, separate from the `PATCH` call that updates the location profile. Under the base URL `https://api.zoom.us/v2`, the request is:

```
PUT /rooms/locations/{locationId}/location
```

The endpoint inventory `rooms.md` in the Zoom plugin for Claude summarizes it as "Change the assigned parent location" and gives it the operation ID `changeParentLocation`.